Priya runs engineering at a logistics company, and every Friday she opens a dozen repositories one by one to see whether the automated reviewer has been commenting on pull requests. She keeps a tally in a spreadsheet, and it is always out of date.

Her organization uses Claude Code Review, which already collects this activity in one place. The analytics dashboard at claude.ai/analytics/code-review shows Code Review activity across the whole organization, so Priya can open that single address instead of visiting each repository. There she sees pull requests reviewed, spend so far this month, feedback, findings by severity level, and a breakdown per repository. If she copies cost figures into her Friday report, she should label them as analytics figures, because they can differ from the invoice. The Anthropic bill holds the invoice-accurate spend.